**Q: Can Anthropic's Small Business plugin stand in for my accountant or lawyer?**

A: It is not offered as a source of professional advice. The plugin's README carries a notice marked Important, which says the plugin "assists with small business workflows but does not provide financial, tax, legal, or HR advice." The notice also says that you should review all outputs before using them, and that a qualified professional should review them too where appropriate. The warning covers all outputs, so it holds even for skills that work in those areas, such as tax-prep, contract-review and hiring-screener.